A Go client that rejoins a Claude Managed Agents session mid-session needs to follow new events without handling old ones twice. The solution is to deduplicate by event ID in a fixed sequence: open the stream, which starts buffering; read the history and record each ID; then read live events, passing over any recorded ID. In the Go SDK's beta namespace, the stream comes from `client.Beta.Sessions.Events.StreamEvents` and the history comes from `client.Beta.Sessions.Events.ListAutoPaging`.